To get an unbiased review of generated lighting plans, a developer on a theater-production tool is sketching a second service. It would receive only the finished plan and a checklist, with none of the drafting agent's reasoning. He is about to write the plumbing that starts this reviewer after each draft.

With Claude Managed Agents (beta), that plumbing is unnecessary. Once an outcome is defined on a session through a `user.define_outcome` event, the harness provisions a grader automatically. The grader is an evaluator that checks the artifact, here the lighting plan, against a rubric, the markdown criteria that the developer supplies. It works in a context window separate from the main agent's, and that separation exists to keep the agent's implementation choices from swaying the evaluation. His part is to write the rubric and describe the result.